**Adding a per-call check to a tool that merges pull requests**

A custom tool that merges pull requests runs in your own code whenever a Claude Managed Agents (beta) agent requests it. To get a verdict on every request first, let the server check each call, then execute the allowed ones and skip the rest. The setting goes on the custom tool's definition:

```json
"permission_policy": {"type": "auto"}
```

Java and PHP developers set the same field as `permissionPolicy`, and in C# and Go it is `PermissionPolicy`.